The `testdino-audit` skill, from the TestDino plugin in anthropics/claude-plugins-community, tells Claude not to start the TestDino audit flow for generic requests. Its rule reads: "If the user asks for a generic review or audit, do a normal review in chat." The word "audit" alone therefore does not trigger the TestDino MCP server's audit tools. The skill reserves those tools for cases where the user explicitly asks for a TestDino audit of Playwright test code.